One pretty-printed JSON file per request, sorted into folders by date: that is how a workout-planner app has been saving its Claude API traffic. The developer now needs to see which request rewrote an earlier turn and cost Claude Haiku 5.5 its reasoning.

Haiku 5.5 has preserved thinking, where a replayed `thinking` block stays valid only if the system prompt, tools and earlier messages match what produced it. Captures for diagnosing it use JSON Lines. Each conversation gets its own `.jsonl` file, and each line holds one request body, in send order.

The developer regroups the saved bodies by conversation and writes one per line. The `prefix_diff.py` script from the `/claude-api preserved-thinking-migration` workflow then compares consecutive pairs:

```text
python3 shared/preserved-thinking-migration/prefix_diff.py captures/conversation-0001.jsonl
```

It reports `MATCH` or `MISMATCH` for each pair.